**Q: Claude for Manufacturing: where are sensitive numbers like labor rates supposed to be kept?**

On the encrypted/secret side of config. The plugin's setup skill, `onboarding`, captures a small set of commercially sensitive values, and the file `shared/secret-config.md` makes storage the first rule for handling them. The rule reads:

> Storage — the encrypted/secret side of config, not a plain-text config file that could be committed to a repo or copied between customers. The rest of the config can live in the clear.

The restriction therefore covers only the sensitive values. Other settings that `onboarding` collects, such as export paths and shift boundaries, may stay in readable form.